**Structured data treated as a paragraph**

Diego's recipe app fetches two things from a server for use with Claude: a structured list of recipe names and the plain wording of a chosen recipe. His code handles every response the same way, so the list shows up as one long string full of brackets and quotation marks.

The app is a Model Context Protocol (MCP) client, and what it fetches are MCP resources, the primitive through which MCP servers expose read-only data. An MCP client that reads resources needs proper MIME type handling for JSON and text content. A MIME type is a label identifying the format of a piece of content.

The fix belongs in the client's resource-reading code: go by the MIME type, handling JSON content as JSON and text content as text. Claude Academy's "Introduction to Model Context Protocol" teaches this with the MCP Python SDK.